**Invoicing for 250 listings when some were never written**

A florist network bills member shops per product listing that its agent writes. When a background batch reports that it finished, the billing code charges for all 250. A shop complains that several listings are missing.

The batch was a workflow run in Claude Managed Agents (beta), the execution of a program the agent wrote to run many agents, each in its own session thread. It ended with this `result`:

```json
{"type": "completed"}
```

That value means the workflow finished running. It doesn't say whether the work passed. A run can end `completed` even though work on its threads failed or a thread couldn't be created.

Before invoicing, the code should read the events of each of the run's threads to find failed work. Those threads are the ones whose `session.thread_created` event had the run's `workflow_run_id`.